Freezing the working directory for bash commands in Claude Code is the job of the `CLAUDE_BASH_MAINTAIN_PROJECT_WORKING_DIR` environment variable, and naming extra working directories on the command line is the job of `--add-dir`. Both came in version 1.0.18, alongside streaming input that no longer needed `-p`. Paths written with a tilde (`~`) have been expanded by the `/add-dir` command since Claude Code 1.0.42.